Organization settings > Capabilities is where maps and image search results are enabled on a Claude Enterprise plan. Both features are off by default for Enterprise organizations, and the roles that can turn them on are Owner and Primary Owner. After they are active, some data is shared with third-party services: Google for maps content and Bing for image results.